A new marketing coordinator, Andre, has his exports gathered in a folder and Claude Cowork pointed at it, but he isn't sure what to type. He needs slides for the review, a short team update, and something his manager can check later.

The suggested Claude Cowork prompt for an ad performance recap asks for all three:

```
Analyze this campaign's ad performance and build the recap deck: what worked, what didn't, and what we change next time. Post a digest to the team Slack with the top three movers, and create a shared artifact I can refresh from the underlying data.
```

The first sentence steers the analysis toward a recommendation. "Top three movers" limits the Slack post's length, and the shared artifact gives stakeholders one link. The prompt works whether or not Andre has the Marketing plugin.